Confirming that an edit was really applied takes two tool calls in the MCP Inspector, the Python MCP SDK's browser tool for MCP (Model Context Protocol) servers. For example, a developer sets `doc_id` to "deposition.md", `old_str` to "This" and `new_str` to "A report", runs the editing tool, and checks for success. A second call to the reading tool, `read_doc_contents`, shows whether the text changed. The editing tool in this example is `edit_document`.